**If I connect Claude Tag to AWS or Google Cloud, do I still have to write JWT verification code, or is that just for gateways?**

It depends on the destination, since each one connected through Federated agent access enforces the identity token's values in its own way:

- A gateway you run verifies the token itself.
- An AWS role pins the values in its trust policy, which matches on `sub` and `aud` only.
- A Google Cloud identity pins them in an attribute condition, which can read `sub` or `tenant`.
- An authorization server accepts the token as a JWT bearer grant.

With AWS and Google Cloud, your work is the policy or condition. All four must check the subject or `tenant`, because one issuer serves every Claude Tag organization.